Marcus supports a university research lab's tooling. His Claude Code policy mod, a mod listed in `prependPlugins` that can refuse other mods before they load, already has tests with small stand-in mods. Now he wants one stand-in to sit at a different point in the running order.

In the Claude Code test kit (`claude-code/testing`), that position is called a tier. A mod written inline in a test's `plugins` array loads as `user` by default. To load it somewhere else, Marcus adds a `tier` field to that mod's object:

```typescript
const reader = {
  name: 'reader',
  tier: 'append',
  register(on) {
    on('tool.call', async ($, e, next) => {
      return { result: 'reader answered' }
    })
  },
}
```

He then passes `{ plugins: [reader] }` to `test` ahead of the test body. This field differs from the `tier('prepend')` call at the top of the file, which places the mod under test.